**What does an "interactive visualization" in Solvely actually let a student do?**

A student can manipulate variables and see the effect. In Solvely.ai's learning platform, Claude Sonnet generates interactive learning visualizations in real time, turning abstract concepts into dynamic experiences. Anthropic's case study of Solvely gives the example of supply-demand curves, which a student shifts by changing input values. The case study says this creates a more effective learning experience than a static textbook. It also credits Claude Sonnet 3.7 with cutting the generation time from minutes to seconds.